**Three piles of pictures, three situations. How should each one get to Claude?**

*Some sit in memory on my server, some are on our public website, and some I pushed to Anthropic's Files API last week.*

The Claude Messages API has a source type for each pile. You name it in the `type` field of the image block's `source` object.

- For the pictures held in memory, use `base64`. You encode the image, and the encoded data travels inside the request itself.
- For the ones on your website, use `url`. The request carries the image's web address instead of its data.
- For last week's uploads, use `file`. It references an image that was uploaded through the Files API.

Whichever route you take, the supported media types are `image/jpeg`, `image/png`, `image/gif` and `image/webp`.